Moving from $103 USD to $139 USD per run lifted mean F1 from 0.760 to 0.831, a 7.1-point improvement over Claude Sonnet 5.5 alone, in Anthropic's internal defect-search benchmark on Claude Managed Agents. The $139 USD setup was also 31% cheaper than Claude Opus 5.5 alone at `medium` effort and 0.4 points ahead of it, though the 95% interval, from 1.1 lower to 1.9 higher, spans zero. The setup was multiagent orchestration with Claude Opus 5.5 leading at `high` effort and Claude Sonnet 5.5 subagents handling the parts.